**Checking whether an inherited integration is up to date**

A developer takes over a penetration test report generator whose configuration names `claude-mythos-5`. Nobody on the team remembers when it was chosen, and she wants to know whether something newer exists in the same line and what switching would involve.

Claude Mythos 5.2 is the current Mythos model and succeeds Claude Mythos 5. The older model still has Active status (verification required), with retirement no sooner than June 9, 2027, so the generator does not have to move immediately.

Anthropic provides a migration guide that explains what changes when moving from Claude Mythos 5 to Claude Mythos 5.2. She can review those changes against the generator's code before switching. One difference already matters for cost estimates: prompt cache reads, which reuse cached prompt content, cost 2.5% of the base input price on Claude Mythos 5.2 and 10% on Claude Mythos 5.